A developer building a tutoring app keeps notes on each student in a Claude Managed Agents memory store, and she wants the teacher dashboard to refresh whenever the agent edits a note. She opens the webhook settings in the Console, looks for a "note changed" notification, and finds only `memory_store.created`, `memory_store.archived` and `memory_store.deleted`.

Nothing is missing by accident. Managed Agents webhooks, the HTTPS POSTs that Anthropic sends when a resource changes state, deliberately have no `memory_store.updated` type. Individual memories and memory versions emit no webhook events at all. Even deleting a store removes its memories and versions without per-memory events, and the single `memory_store.deleted` event is the signal.

To track changes to individual memories, she should poll the memory-versions endpoints. A background job that checks them on a schedule can update the dashboard, while webhooks keep covering the lifecycle of the store itself.